Priya leads a platform team at a logistics company. Her developers have started using coding agents, and she worries that an agent knows nothing about which packages the company trusts or how its software supply chain is governed. She wants an integration that comes from the vendor her team already uses.

The JFrog plugin for Claude Code matches that need. It is the official JFrog plugin, made by JFrog and listed in the Claude plugin marketplace. Its listing says it connects Claude Code to JFrog "to manage, secure, and govern your software supply chain" and gives agents "the context to build secure, compliant software."

Priya's developers would install the plugin and authenticate. After that, Claude Code is connected to the company's JFrog Platform, and relevant requests that developers type in natural language are routed through JFrog for action.